One active consumer per subscription stream, in each environment, is the limit recommended for a Zoom WebSockets integration. Alongside it go a cap on retries, an alert once failures have been sustained, and exponential backoff with jitter, so that waits between reconnect attempts grow and vary. Under its runtime reliability step, the WebSockets runbook of the partner-built Zoom plugin for Claude (anthropics/knowledge-work-plugins) presents these rules together as its "Minimal Reliability Policy".